`download_failed` is the `state_changes` type for a download that did not finish, whether it broke or was canceled. Applications send it inside a `browser_state` block for the Claude API's browser use tool (`browser_toolset_20260801`). It requires `download_id` and `url`. Its optional `error` field carries the reason when the browser provides one and is otherwise left out.

```json
{
  "type": "download_failed",
  "download_id": "dl-3",
  "url": "https://example.com/pricing/price-list.csv",
  "error": "Connection lost"
}
```